Vaults, skills, files, environments and agents are best handled from a shell with the `ant` CLI, while events and sessions are best handled from code with an Anthropic SDK. Capability is not the reason, because the CLI and the SDK hit one and the same Claude API. What differs is the place a call belongs. The first set of resources is called the control plane, and the second is called the data plane.